**We have an MDM profile and a managed-settings.json on the same laptops. I figured Claude Code merges them. Does it?**

By default it doesn't. When more than one mechanism delivers a managed policy to the same machine, Claude Code uses one of them and ignores the others. Splitting your organization's keys between the profile and the file can therefore leave part of the policy unapplied.

The mechanisms involved are server-managed settings, MDM or OS-level policy, the `managed-settings.json` file, and the Windows `HKCU` registry. If you want all of the delivered policies to count, there is an opt-in that applies every source.